Sizing the video of an embedded Zoom meeting means giving a `width` and `height` for the `default` view and the `ribbon` view under `viewSizes`. The example in the partner-built Zoom plugin for Claude uses 1000 by 600 for the first and 300 by 700 for the second. Alongside the sizes, it sets `isResizable: true` and, inside `popper`, `disableDraggable: false`. In Zoom Meeting SDK Web Component View, all of these settings belong to `customize.video`, which is passed to `client.init()`.